For release days, an open-source project has a script that asks Claude for a changelog and passes it to a publish tool. The script drives its own loop instead of a tool runner, and it sets `eager_input_streaming: true` so the text streams unbuffered.

In this mode the Claude API does not validate tool input, so a manual loop has to validate it. TypeScript code checks the `tool_use` block against a schema:

```ts
const parsed = schema.safeParse(block.input);
```

Python code uses a pydantic model or explicit type checks. A client that reads raw server-sent events (SSE), including one built on cURL, should `JSON.parse` the accumulated fragments strictly and then validate the result.

A validation failure is treated exactly like invalid JSON. The publish tool does not run, and the raw text goes back to Claude in a `tool_result` with `"is_error": true` so that it can retry.